**`alwaysStartWithDefaultModel` and previously saved choices**

`alwaysStartWithDefaultModel` is the key in Claude Desktop on third-party (3P) that, when `true`, starts each new chat, task, and Code session on the default model at its starting effort level. Turning it on doesn't erase anything. Claude Desktop keeps the model and effort choices that users saved earlier, and if the setting is turned off later, those choices apply again.